**Q: How do I get back to my personal Claude account in Claude Code after signing in to my employer's org? I mostly work in VS Code.**

If you're signed in to an organization managed in the Enterprise Admin Console, run the login command again and select your own account:

```text
claude auth login
```

To sign out of everything instead, run:

```text
claude auth logout
```

Since you use VS Code, run these commands in a terminal. Keep in mind that your organization's console settings apply in Claude Code only while you're signed in to the organization, so they aren't applied in the terminal or in VS Code once you switch to your own account.